The owner of a home renovation business has two questions this morning. How many appointments and open opportunities are in her GoHighLevel account? And did more new visitors come to her website?

The Windsor.ai for CRM & Pipeline plugin for Claude has a skill for each question, and both work through Windsor.ai. The `gohighlevel` skill analyzes GoHighLevel CRM (customer relationship management) data such as contacts, opportunities, pipeline stages, deal value, appointments and campaigns, so it fits her first question. The `google-analytics-4` skill analyzes Google Analytics 4 (GA4) data for a website or an app, such as sessions, users, new users, engagement and conversions/key events, so it fits her second. Both skills are described as analyzing data. Confirmed changes in GoHighLevel belong to a different skill in the plugin, `crm-manage`.